**Sending a routing header along with the token**

The inference endpoint at Ibrahim's bank expects an `X-Org-Route` header on requests, and the right value is known to the same script that fetches each user's token. Ibrahim, a platform engineer, wants Claude Desktop on 3P to take both from that script.

A credential helper can supply both. The helper is the executable set in `inferenceCredentialHelper`, and it prints the inference credential to stdout. Instead of a single bare token, it can print a JSON object that includes request headers:

```json
{ "token": "...", "headers": { "X-Org-Route": "prod" } }
```

Claude Desktop merges these headers over the ones in `inferenceCustomHeaders`. On a conflict the helper's value wins, so if `inferenceCustomHeaders` also sets `X-Org-Route`, requests carry `prod`. The JSON object must be the only thing on stdout, and the helper must exit with code `0`.